Marisol, a dental office manager, signed up for three courses in Claude Academy, Anthropic's free learning site at academy.claude.com, during a slow month. Now appointments have picked up, and her enrolled list is crowded with a course she can't touch until summer. She worries that dropping it will wipe out the lessons she has already finished.

Claude Academy lets her set the course aside without losing that work. She opens the course page and chooses **Withdraw from course**. The course disappears from her enrolled list, but her progress is kept. When she enrolls in it again later, she picks up where she left off instead of starting over from the first lesson.